**We have a PostgreSQL 14 cluster sitting around. Good enough for a self-hosted Claude Managed Agents server?**

Version 14 falls below the requirement. The database for self-hosted Claude Managed Agents is PostgreSQL 16 or later, so upgrade that cluster or provision a newer one.

The server, `cma-server`, uses the database to store agents, sessions, and each session's history. It can run without a database, but then all of that data is held in memory, and restarting the server erases it. If you need agents and sessions to still be there after a restart, give the server a PostgreSQL database at version 16 or later.